**Should I ask Google Cloud support what my Claude rate limits are?**

*We pay through Google and sign in through Google, so I've been assuming that Google sets the throughput for Claude Models on Google Cloud (Anthropic managed) too.*

Google Cloud handles access and billing for this offering, but Anthropic manages the rate limits. You can look them up yourself in either of two places:

* **Claude Console:** Open it and go to the Rate limits page at `platform.claude.com/spending/rate-limits`.
* **Rate Limits API:** Use it to read your limits from code. Authenticate with Google Cloud credentials, because API keys, including Admin API keys, aren't supported on this offering.

Requests for higher limits also go to Anthropic, where Anthropic Support reviews them.